"Much more digestible for the model" is how n8n's JP van Oosten summed up breaking workflow assembly into small steps. Rather than emitting an entire workflow as JSON, Claude issues separate function calls that add a node, link it and set its configuration, one node after another. A Claude customer case study says this change solved the JSON generation problem and played to the model's strengths. It became the tool-based architecture of n8n's AI Workflow Builder, whose prompts were later tuned for Claude Sonnet 4.5.